The Team Chat / Chatbot deployment guide is part of the partner-built Zoom plugin, a Claude plugin for planning, building and debugging Zoom integrations that lives in Anthropic's knowledge-work-plugins GitHub repository. Its first basic requirement concerns the webhook endpoint, the URL where the integration receives calls from Zoom. According to the guide, that endpoint must be reachable by Zoom, which means it has to be exposed over public HTTPS.